**tres-asc845-swap-reprice-skill: MCP connection and naming rule**

The tres-asc845-swap-reprice-skill, in the TRES Finance plugin for Claude Code, requires the TRES Finance MCP connector. Every GraphQL call it makes goes through the `execute` tool of the MCP server named `user-tres-finance`. Variable keys and nested input fields in those calls must be written in camelCase. The date filter key, for instance, is `timestamp_Gte`, and the form `timestamp_gte` is not the one to use.